**Change request: attach a CMEK key to the `support-bot` workspace**

**Product:** Claude Platform

**Summary.** We request approval to attach a customer-managed encryption key (CMEK) to one workspace. A CMEK key is one that we hold in our own cloud key service and that Anthropic uses to encrypt certain data at rest.

**Method.** Claude Platform allows an encryption key to be added and attached with the Admin API, and we intend to take that route. The work has two parts, adding the key and then attaching it. We will pause between them so that a second engineer can confirm that the right key was added.

**Rollback plan.** None exists for the attachment. An attached key can't be removed, and it can't be replaced with a different one. Approvers should treat this change as permanent and should not expect a revert step.

**Side effects for approvers to accept.**

1. *Data retention.* On Claude Platform, a workspace that has a key must retain data. By approving, the owners of `support-bot` accept that this requirement will apply to their workspace.
2. *Access Transparency.* Attaching a key can switch on Access Transparency, either for one workspace or for the entire organization. Because the effect may extend past `support-bot`, this request goes to organization-level approvers as well as to the workspace owners.

**Open item before scheduling.** Establish whether this attachment would turn on Access Transparency and at which scope, and add the answer to this request.